# Questions from a team adding sign-in to a Linked billing integration

*We already support Linked billing. How much carries over to signing in with Claude?*

Five areas are common to both: endpoints, client authentication, token requests, lifetimes, and redirect URI rules. The "OAuth endpoints and parameters" reference describes them for the two flows.

*What happens if the shared reference and a sign-in rule conflict?*

For a sign-in request, the rule specific to sign-in takes priority. Refresh is one such case, since sign-in has its own refresh rules that replace those for billing connections.

*Can we reuse our authorization request as it stands?*

Check it for three parameters that sign-in doesn't use: `connection_type`, `connection_auth_target`, and `user_profile_id`. A sign-in request should omit them all.

*Does the person pick an organization, as with billing?*

Linked billing needs one of the person's Claude organizations. Sign-in doesn't, provided that the request has no `connection_type` and asks only for `openid`, `email`, `profile`, or `offline_access`. The approval page then has no organization prompt. Any request outside those conditions needs an organization. Separately, **Who can link** in the app's settings can still admit only members of your own organization.

*Is signing in with Claude ready for production?*

It might not be suitable for that. Anthropic classifies it as a Beta Service, which is prerelease software. It is provided under your agreement with Anthropic, such as the Commercial Terms of Service, together with the Service Specific Terms. During the beta, its endpoints, its parameters, and its behavior are all open to change.